A graduate student asks Claude Code to have a subagent, a helper agent that works on part of a task and reports back, survey a large codebase and summarize every module. On an earlier version the report came back as a fragment that began partway through, because the subagent had hit its output token limit and only the end of its answer was returned.

Claude Code 2.1.325 improved this case. When a subagent is cut off at the output token limit, it is now asked for the whole answer again, more briefly, instead of handing back only the end. For the student's survey, that means the subagent is asked to cover every module in a shorter report.